**`0700`, `0600`, `0400`: which mode goes where on a new tunnel host**

Three modes and one owner ID, `65532`, cover the protected files when a Docker Compose host joins a Claude Enterprise MCP tunnel.

| Mode | Ownership | Path |
|---|---|---|
| `0700` | owner and group `65532` | `data` |
| `0600` | owner `65532` | `data/tls.crt`, `data/tls.key` |
| `0400` | owner and group `65532` | `data/connect-token` |

After the TLS files are in place, remove whatever copy was used to transfer them. The directory itself comes from `sudo install -d -m 0700 -o 65532 -g 65532 data`.